**Q: From memory, the Zoom plugin's quick reference table for Zoom Video SDK for Web events has only `connection-change` under Session, and joins and leaves sit under Participants. Is my memory sound?**

It is. In that table, part of the events reference in the partner-built Zoom plugin for Claude, `connection-change` is the single entry under Session. Participants lists three events: `user-added`, `user-removed` and `user-updated`, which fire when participants join, leave or have their properties change. The Video row holds four: `peer-video-state-change`, `video-capturing-change`, `video-dimension-change` and `video-active-change`. The table is a short list, and the full reference also describes video events that the row omits, such as `video-spotlight-change`.